Since the form raises no errors, a developer at a language-learning startup concludes that the company's conversation-practice app on Claude Platform must qualify for Anthropic's safeguards program. Paying learners use the app every day.

An accepted form proves nothing about fit. The Verification Portal, Anthropic's site for applying to programs, can accept an application from an organization that can't use what it applies for. Before applying for Enterprise Frontier Safeguards (EFS, in beta), the developer should check two limits. First, EFS is for an organization's internal use only, unless Anthropic approves the company to offer EFS to its customers. Second, an organization with HIPAA readiness turned on can't get EFS. With learners outside the company using the app, the internal-use limit is the one this startup needs to examine first.